A ralph loop finishes when the last assistant message contains text between `<promise>` and `</promise>` that exactly equals the `completion_promise` field; the comparison runs only if that field is non-empty and not "null". On a match, "✅ Ralph loop: Detected completion" is printed, the state file is deleted and the exit code is 0. The message is fetched like this, and perl then extracts the promise:

```bash
TRANSCRIPT_PATH=$(echo "$HOOK_INPUT" | jq -r '.transcript_path')
LAST_OUTPUT=$(grep '"role":"assistant"' "$TRANSCRIPT_PATH" | tail -1 | jq -r '.message.content | map(select(.type == "text")) | map(.text) | join("\n")')
```

The code belongs to `hooks/stop-hook.sh` in the ralph-loop Claude Code plugin.